A plain-spoken electrician fears that by the fifth post, AI-written captions will stop sounding like him. The worked example for the social-content-engine skill, in Anthropic's small-business plugin, addresses this with a voice profile, a description of how the owner writes, kept in `shared/voice-profile.md`. Claude anchors on the profile before each caption, not just the first.

For the sample owner, Ray Okonkwo of Okonkwo Mechanical, the profile calls for short sentences, contractions and "the work" not "solutions." His never-do list includes "reach out," "we're excited" and "solutions," which the example says are the first thing he would have flagged. His Jul 8 Instagram caption avoids them with lines such as "Cheap fix if you catch it. Not cheap if you don't." The Jul 11 email about service-plan renewals is written as text only, with no Canva design involved.